**I'm pretty new to this and was reading about the Stack Internal plugin for Claude. I assumed it talks to one server for everybody. Is there just a single address?**

No, there are two. The Stack Internal plugin, made by Stack Exchange, Inc., includes a pair of MCP connections, each listed with the host that it connects to:

- Stack Internal MCP EU connects to `mcp.eu.stackinternal.com`.
- Stack Internal MCP US connects to `mcp.stackinternal.com`.

The two hostnames differ by one label. The EU address has `eu` between `mcp` and `stackinternal.com`, while the US address carries no region label at all. Both connections appear under "What's included" on the plugin's Claude marketplace listing.